To point a remote MCP server in Claude Code at the `/mcp` path under your provider's base address, you can reference the base URL variable directly. Claude Code blanks credential variables in a remote server's `url` and `headers`, but a provider base URL is still expanded, provided its value has no credential embedded in it, such as a username and password. Under that condition, `"url": "${ANTHROPIC_BASE_URL}/mcp"` resolves using the value of `ANTHROPIC_BASE_URL`.